The header named `request-id` is included when Claude Models on Google Cloud (Anthropic managed) returns a successful response. That offering is the Claude API operated by Anthropic, with Google Cloud handling access and billing. Since `request-id` is a response header, code that wants the request ID reads it from the headers of the successful response.